**Claude Startups in 2026: a timeline**

Claude Startups is Anthropic's program for founders who are building companies on Claude. Its history through mid-October 2026 runs as follows.

**Earlier in 2026: launch.** Anthropic started the program some time before October. Members in this first phase received Claude credits and tools, a connection to a community of builders, and access to ecosystem news and product features. By Anthropic's account, many fast-growing AI-native companies joined.

**September 2026: the pricing reference point.** Anthropic used partner list prices as of this month to value the partner offers it announced in October. The combined maximum value of all those offers came to $45,000.

**October 6, 2026: expansion.** Anthropic announced that it was expanding Claude Startups and opening it to more companies. The member benefits it listed included a year of the Claude Team plan, API credits, special offers on tools that help with running an AI-native company, and office hours with Anthropic's Applied AI team. New with this phase was the Claude Startup Stack, a set of benefits for the tools a startup runs on, from sales to design to data engineering, offered by companies building with Claude. Stack discounts and credits are worth up to $45,000, but the actual value depends on which offers a member redeems, its plan and its team size. Partners provide the offers under their own terms, and a company may not be able to receive or combine all of them.

**October 13, 2026: cohort full.** One week after the expansion, Anthropic added an update saying that the current cohort was full and that it was not accepting new applications at that time. The update pointed readers to the Claude Startups page for more details and answers to common questions.